**Is there a way to pull out only Claude Code costs and see them person by person? My cost report lumps all products together.**

Narrow the report to one product, then split it by who made the requests. In the Usage and Cost Analytics API (beta), that takes two parameters on the cost endpoint:

```
GET /v1/organizations/analytics/cost?starting_at=2026-09-01T00:00:00Z&ending_at=2026-10-01T00:00:00Z&products[]=claude_code&group_by[]=actor
```

`products[]=claude_code` keeps only Claude Code cost, and `group_by[]=actor` breaks it down by actor, the identity behind each request. Send the `anthropic-beta: analytics-usage-cost-2026-08-24` and `anthropic-version` headers with the call. Grouping by `actor` can also return rows for non-user identities and an `actor: null` row for unattributed usage; add `actor_types[]=user_actor` if you want users only.